# Decision guide: weak inputs in the quote-build skill

The quote-build skill in Anthropic's Claude for Manufacturing plugin gives Claude one of three responses when an input to a make-to-order quote is missing or doubtful.

**Block it**
- If a required rate was not supplied, Claude names the rate and the lines it blocks, and gives no total or unit price by any route.
- If a spec on the intake form lacks a source reference, that spec is blocked. An unsourced tolerance is an inference, and inferences get priced and then committed to contractually.
- If the only routing is for an earlier drawing revision, it is shown as superseded and never priced. Hours come from the next rung of the ladder, the ranked list of hour sources (routing, closed-job actuals, confirmed design, first principles).
- If the geometry estimate is still `draft`, it supplies no hours without the estimator's say-so in the run, recorded on the internal sheet.

**Use it with a label**
- A volatile material price is cited as of its date, with a validity caveat on the quote.
- Stale cost history is dated to when each work order closed, because an old comparable helps only if its age is visible.
- Actuals agreeing to within 1% are marked `probable_standard` and never outrank a geometry-derived estimate.
- A Plant context value tagged `assumed` is used, labelled and named as a variance driver where it explains more of a gap than the threshold.

**Raise it openly**
- With no comparable prior job for a new part, Claude says so instead of producing a confident number.
- A quantity far outside the plant's experience is flagged as extrapolation.
- Currency or unit mismatches between the RFQ and cost data are surfaced, not silently converted.
- A date the shop cannot hit is never quietly quoted.